Collecting the output of a long eDiscovery operation from Claude takes three steps. The operation first hands back a job handle. That job is then polled, and for short jobs `waitUntilDone` works well. After it finishes, the job includes a `downloadHandle` for its output. The polling tool in this pattern is `get_jobs`, one of the Epiq Discover tools in the Claude marketplace.